To put one more workspace on a telemetry destination's workspace list in the Claude API, an organization sends a POST request whose path carries the destination's ID followed by the workspace's ID. The workspace list determines which workspaces' spans the destination receives. The route for this operation is:

```
POST /v1/organizations/telemetry_destinations/{destination_id}/workspaces/{workspace_id}
```

This beta operation is called Add a Telemetry Destination Workspace, and it adds exactly one workspace per call.